**Comparing the insights and transactions tools in Era Context**

Era Context, a Claude marketplace plugin for managing personal finances using Claude, lists 24 tools whose names begin with one of six prefixes: accounts, billing, connections, insights, knowledge or transactions. Two of those groups, insights and transactions, are equal in size at five tools each, and both contain names that mention spending. Their verbs set them apart.

| Insights tools | Transactions tools |
|---|---|
| `insights__analyze_spending` | `transactions__list_transactions` |
| `insights__compare_spending_periods` | `transactions__list_recurring_charges` |
| `insights__forecast_spending` | `transactions__list_spending_categories` |
| `insights__get_cash_flow` | `transactions__manage_automation_rules` |
| `insights__get_daily_financial_summary` | `transactions__manage_transaction_tags` |

In the insights group, the verbs are analyze, compare, forecast and get. Three names end in or include spending (analyzing it, comparing its periods and forecasting it), and the two get tools name cash flow and a daily financial summary.

Only two verbs occur in the transactions group. Three tools begin with list, and their objects are transactions, recurring charges and spending categories. The other two begin with manage, and their objects are automation rules and transaction tags. No other group in the plugin uses the verb manage.

The word spending therefore appears in four tool names: three under insights and one, `transactions__list_spending_categories`, under transactions. Between them the two groups account for 10 of the 24 tools, and the remaining 14 fall under accounts, billing, connections and knowledge.